**`SystemMessageContentBlock` in beta system messages (Claude API, C# v13 and Java v3)**

`SystemMessageContentBlock` is the block type reserved for beta system messages. In the C# SDK v13, a `BetaSystemMessageParamContent` holds either a string or a list of these blocks, and a `List<BetaContentBlockParam>` has lost its conversion to that class. In the Java SDK v3 the type is nested, with the full name `BetaSystemMessageParam.Content.SystemMessageContentBlock`, and it offers three factory methods: `ofText`, `ofToolAddition`, and `ofToolRemoval`.